**No error on save, yet no write access**

Picture a team on Claude Platform on AWS that deleted a bucket's IAM roles, then picked the same Amazon S3 bucket for a workspace under Enterprise Frontier Safeguards (EFS, in beta). The save may go through while Anthropic remains unable to write there. The same can happen in any setup whose roles have fixed names. Don't select a bucket with missing roles until they're restored. The cause is that, in these cases, Anthropic runs no pre-save check on a previously used bucket showing as **Draining**.